Sana shared her Claude Code plugin with a coworker, and the bundled server would not start on his machine. Her configuration pointed to a folder inside her own home directory.

The fix is `${CLAUDE_PLUGIN_ROOT}`. All Model Context Protocol (MCP) configurations in Claude Code plugins support environment variable substitution, and this variable expands to the plugin directory. The mcp-integration skill in the plugin-dev toolkit says to always use it for portability, and shows it in a server's `command`:

```json
{
  "command": "${CLAUDE_PLUGIN_ROOT}/servers/my-server"
}
```

Sana replaces her hard-coded prefix with the variable, so that the path is built from the plugin's directory instead of from her home folder. The skill's `.mcp.json` example uses the same variable inside `args` too, as in `"${CLAUDE_PLUGIN_ROOT}/config.json"`.